A `compaction` block from on-demand compaction (Claude API beta) is the signed summary that opens `messages` on every later Messages request. Each such request includes exactly one block and the `compact-2026-09-04` beta header. One valid layout gives the block an `assistant` message to itself:

```json
"messages": [
  {"role": "assistant", "content": [{"type": "compaction", "content": "...", "signature": "..."}]},
  {"role": "user", "content": "Now do the same for Ingredient."}
]
```

The other valid layout makes it the first content block of the first message, which may have the role `user` or `assistant`.